A password, a bearer token or an AWS secret access key can be held by Anthropic and still be used by Claude Tag sessions running in your self-hosted environment. Static secrets like these are delivered to the self-hosted Agent Proxy at the point a request calls for them, unless the proxy has been set to refuse them. This is how the proxy handles credentials saved in your organization's settings.